Setting a session's title from a hook became possible in Claude Code on April 7, 2026, with version 2.1.94. The ability was given to `UserPromptSubmit` hooks. Such a hook supplied the title through a field named `sessionTitle` under `hookSpecificOutput`, written in full as `hookSpecificOutput.sessionTitle`.